# Walkthrough: one long data-migration session on Claude Fable 5.1

An engineer migrates a database with Claude Fable 5.1 over the Messages API. The session mixes hard and easy turns, so effort, the setting for how many tokens Claude spends, should not stay fixed. This model accepts `low`, `medium`, `high`, `xhigh` and `max`.

**Opening turns.** The session begins at `high`. From this level upward, Claude Fable 5.1 needs a large `max_tokens` (`maxTokens` in Java and PHP, `MaxTokens` in C# and Go), because that one hard limit covers thinking plus response text.

**Rewriting the transaction logic.** The most capability-sensitive agentic and coding work is what `xhigh` and `max` are for. The engineer raises the level with a per-message `output_config`, which changes effort mid-conversation while preserving the prompt cache.

**Renaming columns.** Routine or latency-sensitive work can drop to `medium` or `low`, and the team's evals had already shown that quality holds there.

**Running the session on other models.** Claude Opus 5.5 supports the per-message change too, and wants a large `max_tokens` at `xhigh` or `max`. Claude Sonnet 5.6, Claude Haiku 5.5 and Claude Opus 5 support it on supported platforms, but on the last two the change returns a 400 error when thinking is disabled.

On Claude Fable 5, `high` serves most tasks, `xhigh` the most capability-sensitive workloads, and `medium` or `low` routine work, with a large `max_tokens` needed at `high` and `xhigh`. Its lower settings often surpass prior models at `xhigh`, so effort is worth reducing when a task drags on or a more interactive pace is wanted.